`NoClassDefFoundError` and viewBinding errors share one entry in the Contact Center Android troubleshooting guide of the Zoom plugin, a partner-built Claude plugin. For apps using the Zoom Contact Center Android SDK, the guide traces both kinds of error to missing expected dependencies or missing view binding configuration. Its fix has two parts: match the module requirements of the SDK package, and ensure that the build config aligns with the current SDK release notes.